One shared constant holds the OAuth scopes for a customer relationship tool for freelancers, and it includes `offline_access`. The developer is about to import it into the new code path that runs when people add the tool's connector in Claude.

That path needs a different `scope`. In the beta flow for signing up with Claude from a connector, the sign-in request that the authorization server sends to `auth.claude.com` should leave `offline_access` out. A new sign-in that includes it can end the refresh token the product already holds for that person. The place to obtain a refresh token is the product itself: request `offline_access` when the person signs in from there. Two scope lists, one per entry point, cover both cases. Signing in with Claude is a Beta Service, so parameters and behavior can change.